Wei is a market researcher who has Claude Code fetch pages from many different sites. He has approved one domain after another, and his list of saved approvals keeps growing without ever being complete.

A single Claude Code permission rule can cover the whole tool. Permission rules pre-approve, deny, or require approval for actions, and they take the format `Tool` or `Tool(specifier)`. A tool name written without parentheses matches all uses of that tool: `WebFetch` matches all web fetch requests, `Bash` matches all Bash commands, and `Read` matches all `Read` tool calls. Wei replaces his list with one allow rule:

```json
{
  "permissions": {
    "allow": ["WebFetch"]
  }
}
```

Deny and ask rules are evaluated before allow rules, so any matching deny or ask rule still takes precedence over this one.